A build-fixing agent for a mobile game studio runs shell commands, but its handler returns only text. A failed compile, a hung process and a silent success can all come back as an empty string.

Anthropic's orchestration mode example for the Claude API separates these cases in `run_bash`, the Python function that executes commands for the `bash_20250124` tool. It returns an `(output, is_error)` pair. The relevant lines, where `proc` is the `subprocess.run` result:

```python
# when subprocess.TimeoutExpired is caught
return f"command timed out after {BASH_TIMEOUT_SECONDS}s", True

# after the command finishes
output = (proc.stdout + proc.stderr).strip() or "(no output)"
if proc.returncode != 0:
    output = f"(exit code {proc.returncode})\n{output}"
return output, proc.returncode != 0
```

A timeout produces a message flagged as an error. A nonzero exit code N adds the prefix `(exit code N)` and is flagged too. Empty output becomes `(no output)`, and a zero exit code leaves `is_error` false.